A QA automation vendor wants to know whether the plans its test-writing agent receives from a stronger model are being cut short. The developer looks for an indicator in the results and finds none. The agent uses the advisor tool in the Claude Messages API (beta header `advisor-tool-2026-03-01`), whose results include a `stop_reason` field only when `max_tokens` is set on the tool definition. Otherwise the field is omitted.

```json
{"type": "advisor_20260301", "name": "advisor", "model": "claude-opus-5-6", "max_tokens": 2048}
```

With that cap in place, both result variants carry the field: plaintext `advisor_result` and encrypted `advisor_redacted_result`. It reports why the advisor's sub-call ended, typically `"end_turn"`, or `"max_tokens"` when the cap was hit. The values match those of the top-level Messages API `stop_reason`. Even with the encrypted advice from `claude-opus-5-6`, the developer can count how often the cap is reached.